**Q: Once payroll is staged and the books entry is posted, what does Claude suggest doing next?**

The payroll-prep skill in Anthropic's small-business plugin names three possible follow-ups. If cash was the worry going in, the natural next step is `/plan-payroll`, which runs the forecast and the invoice chase ahead of the next run. The `cash-flow-snapshot` skill shows what this run does to the next 30 days. And `/tax-prep` is for when quarterly estimates or 1099s are coming due. The skill limits these suggestions: Claude offers at most three, and it skips any offer the owner has already declined in the same session.